**We run `claude -p` jobs through Vertex, and sometimes a server error chops off a response partway. Does Claude Code handle that any better now?**

It improved in Claude Code 2.1.339, released December 7, 2026. For cases on Vertex and Foundry where a server error cuts off a response, that version changed recovery so that `claude -p` runs began waiting between retries and kept retrying up to the retry limit. Subagents got the same treatment. The improvement named those two platforms, Vertex and Foundry, and those two kinds of work. Retries still end at the limit, so a persistent error can outlast them. Run `claude --version` on the machines that run your jobs to confirm they have 2.1.339 or later.